Recipe suggestions in a meal-planning app need tuning, but each prompt tweak has meant shipping a new build, and undoing one has meant shipping another. The developer wants to try a revision and retreat quickly if users dislike it.

Claude Managed Agents (beta) versions agents on the server: any update that changes the agent yields a new version. A session can be pinned to a particular one, which allows promotion or rollback without a deploy. Pinning happens at session creation, shown here in Python:

```python
session = client.beta.sessions.create(
    agent={"type": "agent", "id": agent.id, "version": agent.version},
    environment_id=environment.id,
)
```

To promote the revised recipe prompt, the app passes the newer version in the `version` field. To roll back, it passes the earlier one for the sessions it creates next.